Rehearsal plans from a choir's scheduling agent keep arriving half-finished. The Python script leaves its loop the first time the agent goes quiet, and that often happens while the agent is waiting for the script to supply room availability.

A session in Anthropic's Managed Agents emits `session.status_idle` both when a turn is over and when it is waiting on the client. `event.stop_reason.type` tells them apart: `requires_action` means that the client owes an answer. A guard on the `case` makes the loop exit only for other stop reasons.

```python
with client.beta.sessions.events.stream(session.id) as stream:
    for event in stream:
        match event.type:
            case "agent.custom_tool_use":
                ...  # handle by evaluated_permission
            case "session.status_idle" if event.stop_reason.type != "requires_action":
                break
```

An idle event with `requires_action` fails the guard, and the loop keeps reading. A stream can also fail or end before the turn is over, so a client should reconnect until it reads the turn-ending status.